`allowAppleEvents` in Anthropic Sandbox Runtime (srt) opens two actions on macOS that are gated differently. Scripting applications that are already running, by sending them Apple Events, is additionally subject to automation consent from macOS TCC, the system's permission mechanism. Launching an application via `open` is not gated by TCC automation consent, and the launched application runs outside the sandbox.